Before a regional theater's marketing staff add a newsletter tool to Claude, the operations manager, Devin, wants a list of its parts and the address it talks to.

The tool is the Email Campaigns & Newsletters - Poptin plugin, and its Claude marketplace listing names three parts under "What's included". One is a connector named Poptin Email Campaigns, which connects to `mcp.popt.in`. The other two are skills: `analyze-poptin-email-campaigns` and `manage-poptin-email-campaigns`.

Devin can note how the two skills divide the work. The `analyze-poptin-email-campaigns` skill reviews campaign performance and inspects saved segments using the connected Poptin account. The `manage-poptin-email-campaigns` skill creates, edits and designs campaigns, reviews launch readiness, sends approved tests, sends or schedules campaigns with confirmation, and pauses, resumes or deletes existing ones.